Customers of a travel site complain about a slow search page, so a database administrator opens Claude Code and types "make it faster." Anthropic's agentic coding guide recommends technical precision, replacing vague terms with specific technical language. Its alternatives to that phrase are "optimize the database query to reduce response time from 2 seconds to under 500ms" or "implement caching to reduce API calls." The guide also advises supplying examples and constraints that show Claude Code what success looks like. The administrator could write "Follow this existing API pattern [paste code]" or "Use this coding style [share style guide]", filling in the real material. According to the guide, concrete examples of this kind give clearer direction than abstract requirements.